Suppose a Claude Managed Agents job runs overnight with nobody available to review tool calls. Calls that need a decision should then be denied, and the developer's own approval function is where that default belongs. The TypeScript client (beta sessions API) picks out the three tool-use event types marked `ask`, consults that function, and replies with `user.tool_confirmation`:

```ts
const toolUse = event.type === 'agent.tool_use' ||
  event.type === 'agent.mcp_tool_use' ||
  event.type === 'agent.custom_tool_use'
if (toolUse && event.evaluated_permission === 'ask') {
  const ok = await approve(event) // yours: ask a person or apply a rule; deny when unattended
  await client.beta.sessions.events.send(session.id, {
    events: [{ type: 'user.tool_confirmation', tool_use_id: event.id, result: ok ? 'allow' : 'deny' }],
  })
}
```